While laying out a support console for a software company, Priyanka has already built an area for the agent's and customer's camera feeds. Customers will also show their screens, and she wonders whether that picture can simply go where the faces are rendered.

In the Zoom Video SDK for Web it gets its own place. The Zoom plugin's screen share guide notes that screen share is different from video and uses a separate canvas or container from the one used for video. Priyanka's layout needs an additional element reserved for shared content.

Which element depends on how she receives the share. The legacy method draws into a dedicated canvas, while the recommended method (SDK 2.2.10+) appends a VideoPlayer element to a share container:

```javascript
// Canvas-based
const receiveCanvas = document.getElementById('share-view-canvas');
await stream.startShareView(receiveCanvas, userId);

// VideoPlayer-based
const element = await stream.attachShareView(userId);
document.getElementById('share-container').appendChild(element);
```

Here `userId` identifies the person sharing.